Part 2M is the M&A module of the cold-start-interview skill, the setup interview of the corporate-legal plugin in Anthropic's claude-for-legal GitHub repository. It takes about 4–6 minutes and runs only when the user has picked M&A as an active module. The questions cover five areas: deal posture, diligence structure, issues memo format, sell-side specifics, and the closing checklist together with deal team briefing. Claude writes the answers to the `## M&A` heading of the plugin config, which lives at `~/.claude/plugins/config/claude-for-legal/corporate-legal/CLAUDE.md`.